**Can I run Claude Managed Agents entirely in our own data center, and how would I get it?**

You can run the service and the sandboxes there. The option is called self-hosted Claude Managed Agents, and it puts Managed Agents on infrastructure that you control, whether that is a cloud account or an on-premise data center. You host two things: the service (the API, the agent loop and storage) and the sandboxes, the isolated workspaces where the agent's tools execute. The model runs at Anthropic or at a provider that you choose.

To get access, contact your Anthropic account team. If your Claude Console organization has already been granted access, sign in to the Claude Console and switch to that organization.